A security analyst, Tomás, learns that the newest commits of a plugin in his team's marketplace contain a flaw. The version currently listed is fine, and he wants it to stay put until the author ships a fix, even though a nightly job keeps moving listings forward.

That job, the `bump-plugin-shas` GitHub Action from anthropics/claude-plugins-community, has an input for this case. `freeze-shas`, empty by default, names pinned plugins to hold at their current `source.sha`, the commit recorded for the entry, and the action skips their bump. A security freeze pending an upstream fix-forward is the README's own example.

```yaml
with:
  freeze-shas: some-plugin
```

Removing the name resumes bumping. Tomás should not use `sha-exempt` here: a frozen entry keeps its SHA, while an exempt entry has none.